Claude Cowork can deliver a revenue-versus-economy analysis as two files. One is a comparison chart in PNG format, ready to place in a deck, such as `Revenue-vs-Economy-Chart.png`. The other is a Markdown summary with talking points for the board discussion, such as `Economic-Context-Summary.md`. Claude builds them from revenue figures in board decks and from GDP growth and inflation data pulled from FRED.